**Q: 400 error from the Claude Messages API whenever my fallback path hits a model from before Claude 4.6. The same payload, `inference_geo` included, works on Claude Sonnet 4.6. Why?**

**A:** The `inference_geo` parameter is the cause. It selects where model inference runs (`"us"` or `"global"`) and is supported only on Claude 4.6 and later models. Older models don't support it, and they don't ignore it either: a request that includes the parameter returns a 400 error.

Remove `inference_geo` from the payload when the fallback targets a pre-4.6 model. Those older models are billed at standard pricing. The 1.1x rate for US-only inference belongs to Claude 4.6 and later models.